A much higher bar applies to AI that touches the product, one founder said, and he credited Claude Code with helping his company meet that bar more precisely. At his company, drafting with Claude Code is open to the whole team, whether for product components, marketing collateral or deck material, with the design system serving as the reference. The founder is Dr. Thomas Kelly of Heidi, quoted in "The Claude Code guide for startups," dated August 20, 2026.